**Can one List projects sweep give me every project's cost code?**

*I was hoping to build a table of projects and their tags without a call per project.*

List projects won't do it, because that Compliance API endpoint leaves tags out. You need Get project details for each Claude Enterprise project, which returns a `tags` object that works like the one on a chat, mapping each key to its current value:

```json
{"cost_code": "CC-4410"}
```

The object is never `null`. Expect `{}` in cases such as a deleted project or an organization that isn't eligible for tags. When the API can't read the tags, the request returns a 503 error instead of an empty object, so retry it with backoff.